**`user.message`: two idle states that return 400**

`user.message` sends your text to the agent in a Claude Managed Agents (beta) session, and two stop reasons on an `idle` session make it return 400. With `budget_reached`, the 400 lasts until you raise or remove the session's budget. With `requires_action`, tool calls are waiting on your client, and you need to answer them first. The second case has an exception: a session with async tools can accept the message while calls are open.